**I assume athletedata lets Claude move workouts around in TrainingPeaks, not just view them. Correct? What else can it change?**

Correct. The athletedata plugin's listing in the Claude marketplace says Claude can schedule and move workouts in both intervals.icu and TrainingPeaks. It names three further actions. In Hevy, Claude can create strength routines and log workouts. It can also log meals, and it can add training to your Google Calendar. So a request to shift a planned session in TrainingPeaks, or to build a new strength routine in Hevy, falls within what the listing describes.